**Sharing a review mode with a Claude Code project**

A team that wants a common review mode in Claude Code can write its instructions as an output style, a Markdown file that changes how Claude works, and commit the file to `.claude/output-styles/`. A new or changed style won't be picked up by a terminal session already running. Claude Code needs a restart, since it reads these files when it starts up.